**Carrier Reseller endpoints in the Zoom Phone API**

Carrier Reseller is one of the tags, or endpoint groups, in `skills/rest-api/references/phone.md`, the Zoom Phone API reference in the partner-built Zoom plugin of Anthropic's knowledge-work-plugins repository. It holds four operations. Three share the path `/phone/carrier_reseller/numbers`: GET lists phone numbers, PATCH activates them and POST creates them. The fourth is a DELETE on a path that ends in `{number}`, and it removes one phone number. Each line below ends with the operation ID.

```
GET    /phone/carrier_reseller/numbers           listCRPhoneNumbers
PATCH  /phone/carrier_reseller/numbers           activeCRPhoneNumbers
POST   /phone/carrier_reseller/numbers           createCRPhoneNumbers
DELETE /phone/carrier_reseller/numbers/{number}  deleteCRPhoneNumber
```